**Worked Example: A Partner Reports a Signup Jump**

Consider a hypothetical company whose referral partner reports a sharp rise in signups, while the company's own activity records show no such rise. This is the kind of case named in the description of `what-if-the-detective-built-this`, the skill inside the Claude marketplace plugin What If the Detective Built This: load it when a partner reports a jump in signups, sales or traffic but your own activity records disagree. Here is how the elements that the plugin's listing describes would map onto the case.

1. **Evidence chain.** The listing says the chain of evidence is rebuilt from the user's own records, so the company's activity records are the material to work from.
2. **Parties.** Each party able to cause or conceal the discrepancy is checked against a record outside its control. The partner qualifies, and the listing adds that the company's own monitors, dashboards and vendors qualify too.
3. **Means.** The listing calls for plain means that the user can inspect and undo, not a black box.
4. **Known threats.** The listing specifies one small prepared check for each known threat.
5. **Deadline.** If the company is under time pressure to accept the partner's figure, the listing says the standing rules are held under the deadline all the same.